**Advice column: "Is the regression free, or only the filtering?"**

*The letter.* My travel app sends Claude API requests to `claude-opus-5-6` with `web_fetch_20260209`. Claude fetches fare pages, then fits a regression with the code execution tool. I assumed only the result filtering was free and the regression would be billed as code execution. Also, half my requests skip the regression. Should they still list the code execution tool so that filtering works?

*The reply.* The regression is covered too. When a request includes `web_fetch_20260209`, `web_search_20260209` or a later version of either, code execution in that request adds nothing beyond standard token costs. The rule makes no distinction between the code behind dynamic filtering and code that Claude runs directly. It is applied request by request, though: one that uses code execution without such a web tool falls under standard code execution pricing.

Your fetch-only requests can leave the tool out. Dynamic filtering is the step where Claude narrows fetch or search results inside the code execution environment, so that the filtering happens before anything reaches the context window. Whenever it runs, the API automatically provisions the code execution that the request needs.

Check the version on the requests that do run the regression. The web tools named above require `code_execution_20260120` or later as their code execution version, so this definition fits:

```python
{"type": "code_execution_20260120", "name": "code_execution"}
```

The earlier `code_execution_20250825` remains a sound pick for requests needing just Bash and file operations, and it behaves alike on all supported models. Programmatic tool calling (sandbox code calling other tools) and REPL state persistence also call for `code_execution_20260120` or later, though Claude Haiku 4.5 has neither feature.